**A 403 that isn't about access**

Luis's docs site rebuilds whenever its repository receives a `repository_dispatch` event. He asks Claude in Slack to kick off a rebuild, and Claude reports a `403` with this message:

```
repository_dispatch is not permitted for this session type.
```

Luis starts rechecking which repositories the channel was granted, but this error says nothing about repository access. In a Claude Tag channel, Claude acts as the Claude GitHub App, whose GitHub Actions permissions are fixed, and sending a `repository_dispatch` event isn't among them. Adding `api.github.com` as a custom connector with his own token wouldn't change that.

Claude does have other ways to start workflows in a repository granted **Read and write**. It can dispatch a `workflow_dispatch` workflow, and it triggers `push` and `pull_request` workflows by pushing a branch or opening a pull request.